Staff at the logistics firm where Fatima is IT administrator already sign in to internal apps once each morning through the browser. She wants a Claude Desktop integration to reuse that sign-in so that nobody has to issue or rotate tokens, and she wants a say in which extensions people can use.

An MCP Bundle (MCPB), a `.mcpb` package containing a local MCP server for Claude Desktop, suits her better than a remote connector. MCPB is the choice for authentication via existing SSO and browser sessions with no token management. It also fits when an organization needs full control over authentication, authorization, and audit logs, or organization-level admin controls such as custom uploads and allowlists. A remote connector is the choice in a different case, when OAuth flows with server-side token management are needed.